**Getting two clean pods for the ping test**

*I want to check whether pings slip past network policies on my self-hosted Claude Managed Agents cluster. Can I use the sandbox where my agent just ran `hostname`?*

No. The test, which pings one sandbox pod from another, needs two running pods in which no session has run a command, and that pod has run one. List the sandbox pods and their addresses first:

```bash
kubectl -n cma get pods -l anthropic.com/role=sandbox -o wide
```

If the Kubernetes cluster doesn't have two suitable pods, start two sessions of an agent that has no tools and send each session a message. List the pods again, then note the first pod's name and the second pod's address for the ping, which must report `100% packet loss` to count as blocked.